**Tool-name-only permission rules for `Write`, `Glob` and `Grep` in Claude Code**

A permission rule made of only a tool name, such as `Grep` or `Write`, matches every use of that tool in Claude Code regardless of path. This is the form to use for `Write`, `NotebookEdit`, legacy `MultiEdit`, `Glob` and `Grep` when the whole tool is the target. Attaching a path such as `docs/**` to one of these names produces a rule that Claude Code accepts but doesn't match.

```json
{
  "permissions": {
    "deny": [
      "NotebookEdit"
    ]
  }
}
```